To administer a Claude organization with the `ant` CLI, someone with the admin role opens a dedicated shell and takes four steps: record which profile (stored sign-in) is active so it can be restored later, clear the API key variable, sign in under a separate profile, and export that profile's token.

```bash
ant profile list
unset ANTHROPIC_API_KEY
ant auth login --profile admin --admin
export ANTHROPIC_AUTH_TOKEN=$(ant auth print-credentials \
  --profile admin --access-token)
```

The sign-in gains `org:admin` on top of its normal scopes because of the `--admin` flag.